A long list of allowed or blocked domains can make web searches fail on the Claude Messages API. The filter list is the usual reason that a search request becomes too large, so it is the first thing to review when this failure appears. An overlong query is a separate problem, reported as `query_too_long`. The oversized request has its own code, `request_too_large`:

```json
{
  "type": "web_search_tool_result_error",
  "error_code": "request_too_large"
}
```

This object is the `content` of the `web_search_tool_result` block.